In a token issued by the AWS STS `GetWebIdentityToken` API, the `sub` claim carries the ARN of the IAM role that made the call, shaped as `arn:aws:iam::<account>:role/<role-name>`. The caller also supplies an audience when requesting the token, for example `https://api.anthropic.com`. To let that workload into the Claude API through Workload Identity Federation (WIF), a developer matches on the role ARN and the audience together in an Anthropic federation rule.